A seed company's catalog agent worked in a demo, and now it has to survive deploys, serve several buyers and split work among subagents. The code is Anthropic's example Python client for Claude Managed Agents sessions created with async tools (`async_tools={"type": "enabled"}`): one event loop, background threads for tools, and a reconnect loop.

Three limits need attention. First, its record of handled events is a plain set in memory:

```python
seen: set[str] = set()
```

A restart wipes it. Record each call's event ID before starting it, and its result before sending it, in storage that outlives the client. Second, it supports one turn at a time, and only on a session that the same process created. Third, after a reconnect it can start a call whose subagent thread has already terminated. To drop those calls, also track `session.thread_status_terminated` events.